**Q: My test tool call through the MCP tunnel succeeded after I added a second Docker Compose host. So the new host is working?**

One success doesn't prove it. On a Claude Enterprise MCP tunnel with several installs, any connected tunnel client can receive a request, so the original host may have handled your call.

On the added host, start the stack:

```bash
docker compose up -d
```

Check the connection next. Then keep testing the tunnel with tool calls while you watch the `mcp-proxy` log on that specific host. You are done when that log shows `request completed` with status `200` or `202`, which tells you that a request was served through the new host.